Ingrid develops software for a film festival and wants to follow just one thread of a multi-thread agent session. She copied the session's streaming URL pattern, added a thread ID, and ended up with a path ending in `/events/stream`, which is not the thread's streaming route.

In the Claude Managed Agents beta Sessions API, the thread routes are shaped differently:

```
GET /v1/sessions/{session_id}/threads/{thread_id}/events
GET /v1/sessions/{session_id}/threads/{thread_id}/stream
```

The first, List Session Thread Events, lists one thread's events. The second, Stream Session Thread Events, streams them, with `/stream` placed directly after `{thread_id}`. The session-level Stream Events endpoint is `GET /v1/sessions/{session_id}/events/stream`, where `/stream` follows `/events`. Ingrid removes `/events` from her thread streaming URL.